Over a long claude.ai chat, Beatrix has designed a small inventory script with Claude. Now she wants it built against the files on her computer, and she is about to copy the whole discussion into a new conversation.

In the Claude Desktop app she can move the chat to the Code tab, where Claude Code works. She right-clicks the chat in the sidebar's list of chats and selects **Move to Claude Code**. If the move succeeds, a new local session opens and the original chat is archived. The option is rolling out gradually.

The step is reversible: **Move back to Chat** in the session menu restores the chat, and the Code session remains afterward. Claude Code also saves a copy of the chat on her computer, which stays even if she deletes the chat.